**Proven domain: scope and duration in Linked billing**

A proven domain in Linked billing (Claude Platform OAuth, beta) covers its own hostname plus the subdomains under it, and it stays proven. Coverage doesn't extend sideways to siblings. With the homepage on `app.example.com`, a redirect URI on `auth.example.com` falls outside it, since neither hostname sits under the other. Moving the homepage up to the parent, `example.com`, brings both hostnames inside one proof.